A principal reviewing a tutor's math lesson plan spots an italic note at the bottom and asks why it's there and what it says about the plan.

The note comes from the `k12-lesson-plan-creation` skill in the GitHub repository anthropics/k12-teacher-skills. The skill draws on the Learning Commons Knowledge Graph, a connector that gives Claude access to academic standards across all 50 states, and it requires those calls whenever the Knowledge Graph is connected. When it is not connected, the skill has Claude draft the math lesson from best knowledge and add this footer:

*"Generated without the Learning Commons Knowledge Graph. Standards and misconceptions reflect general best practice."*

For the principal, the footer signals that the plan's standards and misconceptions were not looked up in the Knowledge Graph and reflect general best practice.